**Q: A `Monitor` call with `timeout_ms: 3600000` was accepted, so I expected an hour of watching. It stopped after half that. What happened?**

The accepted range and the effective deadline differ. For the built-in `Monitor` tool in the TypeScript Agent SDK, `timeout_ms` is the watch's deadline in milliseconds. It defaults to 300000 (5 minutes) and accepts values up to 3600000. The effective deadline, however, is at most 1800000, which is 30 minutes, and any larger accepted value is shortened to that. Your one-hour request became a 30-minute watch.

When the deadline arrives, the watch ends and Claude receives one notice. That notice lets Claude start a new watch if it still needs one, which is how monitoring can continue past 30 minutes.